Editing several assets in one go, adapting them to suit different platforms, and carrying a creative workflow through multiple steps "for polished results" are the capabilities that one Claude marketplace listing claims for its plugin. The tools involved come from Adobe Creative Cloud and handle images, vectors, design, and video. The plugin described this way is Adobe for Creativity.